Per-group artifact rows from the Claude API's beta Get Artifact Activity endpoint can overlap. Someone who held two RBAC groups at any time in the requested UTC day is attributed to both, so the rows do not divide users exclusively. The overlap arises when `rbac_group_id` is the breakout dimension; `product` and `user_id` are the other choices. These dimensions are passed to `GET /v1/organizations/analytics/artifacts` in `group_by[]`, which holds up to 100 entries.

```text
group_by[]=rbac_group_id
```